Unexpected delegation or background runs from an agent that was only given an advisor come from defaults. In Claude Managed Agents (beta), the `multiagent_20261001` type (not offered on Amazon Bedrock) switches on both handing tasks to inline agents and starting workflow runs unless you say otherwise. For a solo agent that still consults a model for guidance, pass this value to `client.beta.agents.create` in the Python SDK. The two settings it turns off are `subagents` and `workflows`.

```python
multiagent={"type": "multiagent_20261001", "advisor": {"type": "enabled", "model": "claude-opus-5-6"}, "subagents": {"type": "disabled"}, "workflows": {"type": "disabled"}}
```